**Q: Please critique this placeholder for an async call on the Claude Messages API. It's `status: "running"`, and the `content` is the vendor's whole acknowledgement response pasted in.**

**A:** Replace the pasted text. The first running result, which is the `tool_result` that makes a call async, should leave out text from sources outside your control, and a vendor's response is one of those. Write the `content` yourself and give it three properties: it's short, it says that the work is still running, and it names what identifies the work, such as a job ID.

```json
{ "type": "tool_result", "tool_use_id": "toolu_01", "status": "running", "content": "Label printing is still running. Job ID: print-204." }
```

The work's output goes in late results, which are later `tool_result` blocks with the same `tool_use_id`.